Monday's leadership meeting is two days away, and a sales director at a commercial insurance brokerage has to say which outreach campaigns are getting answers and how busy her salespeople have been. She would like to ask the questions in plain language.

With the Unify plugin connected to Claude, she can. Unify's Claude marketplace listing says that after running outbound (sales outreach that the seller starts), users can "ask what's working: reply rates by sequence, rep activity, and conversion." A sequence is a series of outreach steps, so reply rates by sequence compare her campaigns. Rep activity covers what the sales representatives have been doing, and conversion is the third measure named.

The listing offers an example request about rep activity that she can type into the chat: "Show me the breakdown of tasks completed by reps over the last 30 days."